**Q: I use beta features through `$client->beta->messages` in the Claude API PHP SDK. Can I get the underlying HTTP response for those calls too, and how do I list the betas?**

Yes. `$client->beta->messages->raw` behaves like `$client->messages->raw`: its methods return the HTTP response and take one array of camelCase keys in place of named arguments. The betas go in that same array under the `'betas'` key. In this example, `$betas` holds the betas that you want to enable:

```php
$response = $client->beta->messages->raw->create([
    'model' => 'claude-opus-5-6',
    'maxTokens' => 1024,
    'messages' => [['role' => 'user', 'content' => 'Hello']],
    'betas' => $betas,
]);

$message = $response->parse();
```

Read headers with `$response->getHeaderLine()`, and call `parse()` for the normal result.